**I'm fairly new to this and want to mark up some arXiv papers with the PDF Viewer plugin. A colleague said I need Node 18 or newer and have to be online for those papers. Is that right?**

Your colleague is right on both counts. The PDF Viewer plugin (`pdf-viewer`) in Anthropic's knowledge-work-plugins GitHub repository requires Node.js version 18 or later. Its PDF server, `@modelcontextprotocol/server-pdf`, runs on your own machine via `npx`. Internet access is required for remote PDFs, such as papers from arXiv or bioRxiv, so opening your arXiv papers from that site needs a connection. The plugin can also open PDFs from local files.